**Debugging prompts in Claude Code: build errors and console screenshots**

"Fix a build error at the root" and "Diagnose from a console screenshot" are two debugging entries in the Claude Code prompt library. For the first, paste the error output into the prompt, then send:

```text
here is a build error. fix the root cause and verify the build succeeds
```

For the second, paste, drag, or @-mention (reference by typing `@`) your screenshot, then send:

```text
here is a screenshot of our Kubernetes dashboard. walk me through why this pod is failing and give me the exact commands to fix it
```